The KMS key behind a customer-managed encryption key (CMEK) setup on Claude Platform on AWS has requirements for both location and type. For location, create it in the AWS account that hosts your organization and in the same region as the workspace. For type, the key is symmetric, its usage is encrypt and decrypt, its key material origin is KMS, and its regionality is single-Region.